Launch can't wait for a board-game rules assistant. Its bucket keeps being refused for transcripts, which stops the whole workspace save, and the developer would settle for storing just the other data there for now.

On Claude Platform, Enterprise Frontier Safeguards (beta) customer-owned storage has two settings on the workspace's **Data retention** page in the Claude Console. To save **Sealed Safety Data storage** alone, keep the Amazon S3 bucket selected there, choose **Not copied to your storage** under **Safety Case and Transcript storage**, and save.

The page doesn't always offer **Not copied to your storage**. If the choice is absent, contact your Anthropic account team. Transcripts and Safety Cases go to the same bucket, so one can't be chosen without the other.